Metricool Social Media Management is a plugin listed in the Claude marketplace and made by Metricool Software S.L. It supplies guided skills for using Metricool inside Claude. The skills cover three tasks: scheduling a first post, reading how the user's social accounts did in the last 30 days, and finding the best times to post on each network.